A price watcher for a secondhand bicycle shop, written in Go, asks Claude to read competitors' listing pages. Those pages change often, so the developer wants each read to skip any stored copy. She also plans to give Claude a memory feature and is looking for the right type name.

Both are Anthropic-defined tools in the Anthropic Go SDK. The web fetch tool is `WebFetchTool20260318Param`, and setting `UseCache` to false through the `anthropic.Bool` helper bypasses the cache:

```go
fetch := anthropic.WebFetchTool20260318Param{
    UseCache: anthropic.Bool(false),
}
```

The memory tool is `MemoryTool20250818Param`. Its `Name` and `Type` marshal correctly at their zero values, so `anthropic.MemoryTool20250818Param{}` is a valid declaration. To include either one in a request, wrap it in a `ToolUnionParam` using the matching `Of*` field and add that to the `Tools:` slice.